**Am I right that a request like "Show me all my scheduled meetings for this week." should skip Zoom MCP in the Zoom plugin for Claude?**

You are. That sentence is one of four sample prompts that the `zoom-mcp` skill, in the Zoom plugin from Anthropic's knowledge-work-plugins repository, says should route to the REST API. The others are "Create a 45-minute design review for next Tuesday.", "Move my Q1 planning meeting to Friday at 3pm Pacific." and "Delete the team sync meeting scheduled for March 10th." Together they cover creating a meeting, moving one to a new time, deleting one and listing the week's schedule. The current Zoom MCP (Model Context Protocol) surface exposes no deterministic tools for any of those operations.